Sofia administers two departments at a logistics company. One reaches its models through an inference gateway, the other through Vertex with Workforce Identity, and she wants to decide centrally how each group signs in to Claude Desktop.

Claude Desktop v1.25927.0 (2026-08-04) added an enum managed configuration key for each case. `inferenceGatewayOidcAuthFlow` sets the gateway sign-in flow, and `inferenceVertexWorkforceAuthFlow` sets the Workforce Identity sign-in flow. These are the MDM key names, deployed by plist or registry, so Sofia pushes the first to the gateway department and the second to the Vertex department.

In JSON, used for a local configuration file or bootstrap remote configuration, the setting is written as `inference.credential.authFlow` with the value `browser` or `broker`:

```json
{
  "inference": {
    "credential": {
      "authFlow": "broker"
    }
  }
}
```